The Compliance API reads a Claude organization's records for audits. In a Claude Console organization, a Console Admin API key (a key that manages the whole organization, created only by admins) can read activity records, known as the Activity Feed, through this API. Timing is part of the condition: this holds for a key created after the Compliance API is turned on.